**Two tracer providers and one Claude API client in C#**

Consider a .NET process that builds two OpenTelemetry tracer providers and calls the Claude API through the Anthropic C# SDK. Which provider gets the SDK's spans depends on subscriptions alone. If both providers subscribe to the SDK's source, both are sent the spans. The client cannot be pointed at one of them, since the C# SDK has no tracer-provider setting. The subscription is made on each provider's builder with this call:

```csharp
.AddSource("com.anthropic.sdk.csharp*")
```